**`image` blocks in browser toolset results**

An `image` block carries a screenshot or `zoom` capture in a result for the Claude API's browser use tool (`browser_toolset_20260801`). The API doesn't downscale toolset images, so resize screenshots before returning them. An image over the model's image size limits causes an `invalid_request_error`. A stricter per-image limit applies once the request holds more than 20 images, and exceeding it causes the same error. Screenshots and `zoom` images in earlier results count toward that total.